**`anthropic-version` and `anthropic-beta` on the RBAC group default endpoint**

`anthropic-version` is an optional string header on `POST /v1/organizations/claude_code/managed_settings/rbac_group_default`, and the example request sends it as `2026-10-21`. The `anthropic-beta` header is different: it is required and must include `ce-claude-code-managed-settings-2026-10-06`. The endpoint writes default Claude Code managed settings and is in beta for Claude Enterprise organizations only.

```bash
-H 'anthropic-version: 2026-10-21' \
-H 'anthropic-beta: ce-claude-code-managed-settings-2026-10-06'
```